What happens to an agent in Claude Managed Agents when the built-in tools such as `bash` or `read` change? The change arrives as a new toolset version, because the agent toolset is static and versioned. This lets developers know exactly what they are getting from the version they name. It also explains why the identifier carries a version suffix: the toolset type is written `agent_toolset_20260401`, with `_20260401` identifying the version.